The state of a conversation can block compaction on the Claude API's Create a Message endpoint, each time with a 400 response. A `compaction` block can record only so many distinct tools, and a conversation that references more gets `compaction_too_many_tool_references`. With no `user` or `assistant` content in `messages` that could be summarized or adopted, the code is `compaction_nothing_to_summarize`. Ending the request on an unfinished `assistant` turn leads to `compaction_incomplete_turn`.